**Q: I copied an MCP prompt example in Python and it uses `base.UserMessage`, but I can't tell where `base` comes from. What's the import?**

It comes from the prompts package of the Python Model Context Protocol (MCP) server library:

```python
from mcp.server.fastmcp.prompts import base
```

That import gives you the message types that a prompt function needs. `base.Message` goes in the return annotation, as in `-> list[base.Message]`. `base.UserMessage` wraps your prompt text as a user message, as in `return [base.UserMessage(prompt)]`, where `prompt` is the string of instructions that you built. Add the import above the function that carries the `@mcp.prompt` decorator and both names resolve.